**Q: We copy our Claude Code policy file into the dev container from the Dockerfile, and I just realized any teammate could delete that line. Is there a way to push policy from somewhere else?**

Use server-managed settings. They deliver Claude Code managed policy from the claude.ai admin console, so the policy lives outside the repository.

Your concern is accurate. A Dockerfile step like this one sits in the repo, where anyone with write access can change or remove it:

```dockerfile
RUN mkdir -p /etc/claude-code
COPY managed-settings.json /etc/claude-code/managed-settings.json
```

Claude Code on Linux applies that file at the highest precedence in its settings hierarchy, but the file only reaches the container through that step. Server-managed settings remove the dependence on the Dockerfile.